Every Friday someone at a puzzle hunt company clicks through a settings page to change where a workspace's model calls run by default, then clicks it back on Monday. A developer wants a scheduled script instead, but worries that it might wipe the list of permitted locations.

The Claude Admin API handles this. Both data residency fields, `allowed_inference_geos` (the geographies that the workspace may use) and `default_inference_geo` (the fallback when a request omits `inference_geo`), go inside the `data_residency` object of a Create Workspace or Update Workspace request. An update keeps the existing value of any field left out, so this fragment changes only the default:

```json
{"data_residency": {"default_inference_geo": "us"}}
```

The new default has to be among the allowed geos. These settings are not configurable on Claude Models on Google Cloud (Anthropic managed).